Before converting an older folder of chats and files to the new format, a finance manager wants to know whether he can change his mind. He pictures trying the new version for two weeks and then going back with everything intact.

Part of that works. In Claude, the older folder-style projects on Team and Enterprise plans are called classic projects, and upgrading one to the redesigned kind archives the original. The archived project can be restored later, so the manager can get his classic project back.

The limit concerns what happens in between. Work done in the new project doesn't move back to the restored classic project. If he spends those two weeks producing drafts in the upgraded version and then restores the original, the drafts will not be carried into it.